The input to a Claude Code `Elicitation` hook, which fires when an MCP server asks for user input mid-task, extends the common hook input fields such as `session_id` and `cwd`. It includes `mcp_server_name` and `message`, plus four optional fields: `mode`, `url`, `elicitation_id` and `requested_schema`. A handler should be ready for the optional ones to be absent.

```json
{
  "hook_event_name": "Elicitation",
  "mcp_server_name": "my-mcp-server",
  "message": "Please authenticate",
  "mode": "url",
  "url": "https://auth.example.com/login"
}
```

The common fields other than `hook_event_name` are omitted from this excerpt.